**Q: A bug I dug into with Claude in my personal Slack channel really belongs to the export team now. Can I move it to their channel without copy-pasting everything?**

Fork the thread. In Claude Tag, `!fork` followed by a channel name and an instruction does this:

```text
@Claude !fork #export-team summarize the export-flow bug for the team: what's been tried, what's decided, and what's still open.
```

Claude starts a new thread in #export-team with your thread as background, and leaves a link in your channel so you can follow along.

Two conditions apply. The target must be a public channel that both you and Claude are in, and your own channel must be public for the fork to run. A fork from a private channel won't run.